A product engineer at an education startup runs two configurations back to back with the same long system prompt. The second one comes out cheaper and starts responding sooner, and he is ready to declare it the winner.

Anthropic's eval-audit-and-sweep skill has a check for this in its audit checklist. If any arm (one configuration in the comparison) benefits from prompt caching, the eval should record cache-read tokens for each trial and report a cache-hit rate for each arm. The reason is that a configuration running with a warm cache gets cached pricing and latency while a cold one does not, so the gaps in cost and time-to-first-token are partly an artifact of run order or cache configuration and not of model quality. Claude is told to flag any comparison in which the arms' cache-hit rates differ materially.